**Q: Pushed a new manifest for the Claude add-in. Some users still get old config, one is stuck in a sign-in loop. Escalate now?**

A: Run the debug command of the `claude-for-msft-365-install` plugin first, from inside Claude:

```
/claude-for-msft-365-install:debug
```

It is meant for any Claude for M365 connection or sign-in that misbehaves, and both of your symptoms are covered. It diagnoses stale config after a manifest update, connection failures, an add-in that does not appear, and sign-in or admin-consent loops. The command triages from the symptom you describe and explains how each connection path works. If a user reaches the connection-failed screen, have them use "Copy error details" and give that paste to the command, which reads it. Most third-party platform questions can be resolved this way without escalating.